**More markers won't repair a badly ordered prompt**

After a week of experiments, the engineer behind a podcast show-notes generator has tried tagging nearly every block of the prompt for reuse, and nothing improves. Each request opens with the episode's title and guest, followed by the network's long style guide.

The trouble lies in the code that assembles the prompt. Prompt caching in the Claude API is a prefix match: a `cache_control` marker caches the prompt from its start up to that marker, and any earlier change invalidates what follows. Because the episode details differ every time and come first, every marker sits behind changed bytes.

Effective caching comes from designing the prompt-building code around this constraint. With the right ordering, most caching works for free, and with the wrong ordering no number of `cache_control` markers helps. Here the style guide should come first, with a marker at its end, and the episode details should come last.